Claude Approvals is a beta agent in Claude Ship, Anthropic's product for automating GitHub pull requests. It applies an approval policy that the team writes as a file in its repo. Claude can approve routine changes where the policy allows, and riskier ones can wait for the people the team names. The policy file says which changes need a person, how many people, and whether Claude's approval counts.